`QUICKDESIGN_BASE_URL` and `QUICKDESIGN_TOKEN` are two environment variables read by the QuickDesign CLI (`@quickdesign/cli`). The first overrides the API base URL, whose default is `https://app.quickdesign.io`. The second overrides the stored token, and it takes precedence over `auth.json`, the credentials file that `quickdesign login` writes. The token variable can be set inline for a command:

```bash
QUICKDESIGN_TOKEN=<supabase-jwt> quickdesign spy brands
```